An application that submits asynchronous transcription work to Zoom Scribe can follow up through status checks or through a webhook callback. Choosing the webhook is optional and means supplying a URL along with a secret in the batch request to `POST /jobs`. The partner-built Zoom plugin, found in the anthropics/knowledge-work-plugins repository, names these in its Scribe skill as `notifications.webhook_url` plus `notifications.secret`.